**`spellcheck` in `~/.claude/settings.json` (Claude Code user settings)**

Placing `spellcheck` in `~/.claude/settings.json` enables Claude Code's prompt-input spell checking in every project you open, just as your other user settings apply everywhere:

```json
{
  "spellcheck": { "enabled": true }
}
```

The feature also needs aspell, hunspell, or ispell on your `PATH`. To switch it off later, edit the same file: change `enabled` to `false`, or delete the `spellcheck` entry.